"We'll archive now and pull the outputs later" is the plan at a company that generates product descriptions for furniture catalogs. A departing retailer's workspace still holds uploaded files and the results of several large jobs.

The plan fails on Claude Platform. When offboarding an Enterprise Frontier Safeguards (EFS) customer, archiving a workspace linked to their user profile can't be undone. It leaves the workspace's files and message batch results undeleted, yet afterward the company can neither download nor delete them. Archiving also detaches the workspace's bucket, and it stops requests, though not always at once.

The company should reverse the order: stop every request that carries the user profile ID and let open Safety Cases close, download the files and results it needs, delete those it must erase, and only then archive each linked workspace.